**Q: I'm an admin and went to the Claude Code page to change "Share cloud sessions", but I can't find it. It lives on that page, doesn't it?**

It used to, but it moved. In the Claude Code 2.1.273 release, the admin "Share cloud sessions" setting for Claude Code on the web was changed to live under Data and privacy instead of the Claude Code page. Look for it there.

The move also widened who can handle the setting: in its new location, Data and privacy admins can manage "Share cloud sessions" as well.